**Sign-in, tokens, and auditing for the local Microsoft 365 connector**

*We already have the local Microsoft 365 connector running in Claude Desktop on third-party inference. Which settings govern sign-in and tokens, and can I see what Claude did with it?*

Look at `microsoftAuthBroker` for sign-in: it chooses how users sign in to the connector. For tokens, which the local connector acquires and stores on each user's device, review the token storage and sign-out behavior, including the `continuousAccessEvaluation` setting. Oversight is possible as well, since administrators can audit the tool calls made through the local connector. Sign-in method matters if you use device-based Conditional Access, which the local connector supports on managed Windows and Mac devices through brokered sign-in.